**I'm writing the heads-up email for our Claude Desktop move to the Enterprise Admin Console. What will people have to redo by hand, even with automatic import on?**

Tell them to set these up again:

* Links on each project's page, and access to a project's folder in Chat
* Design systems they added on the computer
* Sidebar pins of sessions and scheduled tasks
* Marketplaces they added and the plugins from them, plus optional organization plugins that the migration skipped
* App preferences for the model and notifications
* Per-tool permissions other than turned-off or ask-first choices (those two carry over with Claude Desktop 20.12914.0 or later)
* "Always allow" choices in Claude tab tasks and in scheduled tasks

Some attached files and connector sign-ins also need redoing.